**Finishing a cluster design run without losing results**

Results on the work volume must survive until the user has copied them, so a Claude Code session deletes that volume only on the user's word, and then by its name. Other cleanup happens without waiting: the session ends with no jobs running and removes, by name, the run's utility pod (the helper pod that mounts the volume for copying files). During the run it brings back only tables and chosen models, never entire prediction folders, while updating `designs.csv` and `report.md` in the working folder. This is rule 6 of the Binder Gauntlet cluster guide in anthropics/life-sciences.